**Rebuilding a tool's full input from a stream**

Stream events from the Claude Agent SDK are raw, so a tool call's JSON input comes in fragments that your code joins. Start a fresh buffer when a `tool_use` block opens, and read it when the block closes and a tool is current. If `message_stop` comes first, regard the input as incomplete. Each fragment sits in `event.delta.partial_json` in TypeScript, or `delta.get("partial_json", "")` in Python.

```typescript
import { query } from "@anthropic-ai/claude-agent-sdk";

let currentTool: string | null = null;
let toolInput = "";

for await (const message of query({
  prompt: "Read the README.md file",
  options: {
    includePartialMessages: true,
    allowedTools: ["Read", "Bash"]
  }
})) {
  if (message.type === "stream_event") {
    const event = message.event;
    if (event.type === "content_block_start") {
      if (event.content_block.type === "tool_use") {
        currentTool = event.content_block.name;
        toolInput = "";
      }
    } else if (event.type === "content_block_delta") {
      if (event.delta.type === "input_json_delta") {
        toolInput += event.delta.partial_json;
      }
    } else if (event.type === "content_block_stop") {
      if (currentTool) {
        console.log(`Tool ${currentTool} called with: ${toolInput}`);
        currentTool = null;
      }
    }
  }
}
```